**`/<name>` dispatch in the Claude Agent SDK**

Sending `/<name>` in a prompt dispatches an Agent Skill directly in a Claude Agent SDK session. Here `<name>` is the name of a skill, a `SKILL.md` file that the SDK discovered on disk. Direct dispatch works without listing, so the skill runs even when the `skills` option holds a list that leaves it out. That option governs which skills Claude can invoke by its own choice.

```typescript
// TypeScript
import { query } from "@anthropic-ai/claude-agent-sdk";

for await (const message of query({
  prompt: "/security-check",
  options: { skills: ["pdf"] } // security-check is not listed
})) {
  console.log(message);
}
```